**Sketching the last step of our `/token` handler for Claude Managed Agents. What branches does it need once verification has run?**

Two. The handler receives a workload authorization grant (beta, available by request), the JWT that identifies an agent and its organization, and the result of your checks picks the reply:

- **Every check passes:** return a bearer token whose audience is restricted to the request's `resource` value. If `resource` is `https://mcp.example.com/mcp`, that value is the token's audience. Include `expires_in`, and don't add a refresh token.
- **Any check fails:** return a standard OAuth error, such as `invalid_grant` or `invalid_scope`.

A single failed check, such as a reused `jti` or a scope the caller isn't allowed, is enough to take the error branch.